`refused` is a field in the JSON object that Claude Code prints on stdout when `claude plugin configure --values-stdin --json` rejects a plugin option value. The field carries a `message`, and it adds the `option` key when a single option is at fault. This object is printed in addition to the usual failure behavior, in which nothing is saved and the command exits `1`. The `configure` command requires v2.1.285 or later.